**Notes and files for a Claude Security scan**

The Claude Security plugin for Claude Code accepts facts about your system in two forms: up to 10 named files from the folder being scanned, or notes that you type. Supply them in your request or when the scan asks.

```text
/claude-security scan this repository, and read docs/arch.md first
```

A wrong statement can hide a vulnerability, so provide only material that is current and that you trust. If you want patches from that scan, commit the files you named and don't stash them.